**Q: Our IT person is going to configure single sign-on for Claude. What role do they need?**

They need to be an Owner or the Primary Owner. On Claude Team and Enterprise plans, managing SSO (single sign-on) and authentication is limited to those two roles, so giving your IT person the Admin role would not be enough, and a User can't do it either. Managing feedback settings follows the same rule: Owners and the Primary Owner can, while Admins and Users cannot. Both permissions exist on the Team plan as well as the Enterprise plan, with the same two roles holding them on each.